The Presentations & Slides Design - Automations.app plugin, found in the Claude marketplace, describes a wide range of topics for its 23 skills. According to the listing, they cover story structure, slide layouts, typography, visual systems, charts and accessible design. The same description also names investor and sales decks, marketing strategy, research, speaking notes, redesign and export QA.